A dental clinic's office manager wants the front desk software to place calls and send text reminders, and the developer she hired asks whether the account is ready. The first step of the Zoom Phone preflight runbook, part of the partner-built Zoom plugin in Anthropic's knowledge-work-plugins repository, tells her what ready means. It lists three product prerequisites:

- Zoom Phone licenses are assigned.
- Admin access is available for Phone settings.
- If SMS is required, 10DLC/SMS setup is complete.

The third item is conditional. A project that only handles voice calls has two prerequisites to confirm, but this clinic wants text messages, so all three apply. She checks the license assignments, finds out who holds admin access to the Phone settings, and confirms that the 10DLC/SMS setup is finished before the developer does any deep debugging.